Last week a coding session launched cloud machines that nobody had asked for, acting under the cloud identity of the relay that handles its traffic. Dmitri, the cloud administrator, wants such calls turned away.

Claude Code's self-hosted Agent Proxy offers `SELF_HOSTED_AGENT_PROXY_BLOCK_DANGEROUS_CLOUD_CALLS`, which has no default. It names the types of call to refuse when sessions make them as the proxy's cloud identity. The value is `all` or a comma-separated list drawn from `secrets`, `credentials`, `compute`, `storage`, and `read-only`.

```bash
export SELF_HOSTED_AGENT_PROXY_BLOCK_DANGEROUS_CLOUD_CALLS=secrets,credentials,compute
```

Two cautions shape Dmitri's choice. The refusal works on a best-effort basis, so he can't count on it to catch every call. And `storage` and `all` can also refuse S3 and Cloud Storage copies made with other credentials. His sessions copy build artifacts with their own credentials, so he leaves both values out.